The `onboarding` skill of Claude for Manufacturing drops some document requests when a live connector covers them, but two kinds are never skipped. The approved supplier list is always requested, because the ERP holds vendors without recording which ones are approved for what. Anything kept in Microsoft 365 is also always requested, because that connector reads documents but does not know which one is the template.